Consider a script that uploads a file with the Files API, sends a prompt through the Messages API, and then makes an Admin API call, all on Claude Platform on AWS. The first two calls must identify their workspace, as must any Models API or Claude Managed Agents call, because these are inference and resource requests. The third call can leave the workspace out. The header that does the identifying is `anthropic-workspace-id`.